`STARTER_RUBRIC` is an example rubric for a report outcome in Claude Managed Agents (beta), where a `user.define_outcome` event has the agent's deliverable graded against written criteria. Its lines cover four areas: location and format, sourcing, structure and completeness. The heading marks it as a starter whose criteria should be tuned to the job. As a TypeScript constant:

```typescript
const STARTER_RUBRIC = `# Report rubric - starter, tune the criteria
- Output is a single \`report.md\` in /mnt/session/outputs/
- Every claim cites a source URL
- Includes a summary table with one row per competitor
- Prices are current as of the run date and each row says where it was read from
- No placeholder text, TODOs, or empty sections remain
`;
```